# How to connect Claude for Microsoft 365 through your company's LLM gateway

An LLM gateway is a proxy, such as LiteLLM, Portkey or Kong, that your organization runs in front of its model provider. If your IT team uses one, you can use the Claude add-in in Office without an individual Claude account. Ask IT for two values before you begin: the gateway URL and an API token.

1. Open Excel, PowerPoint, Word or Outlook and launch the Claude add-in.
2. On the sign-in screen, select "Cloud provider or gateway".
3. Four connections are offered: Gateway, Vertex, Bedrock and Azure. Choose Gateway. If you aren't sure that this is the right one for your organization, get the connection details from IT.
4. Enter the gateway URL. It is the HTTPS base URL of the proxy, for example `https://llm-gateway.example.com`.
5. Enter the API token and connect. The add-in sends a test request to the gateway, and the main add-in experience appears if the test succeeds.

**How the token is sent.** Every request carries it in the `x-api-key` header by default. An admin can change this by setting `gateway_auth_header: authorization` in the manifest, the deployment file that configures the add-in. The add-in then sends `Authorization: Bearer <token>` instead.

**What you may paste into the token field.** Enter only a token that the gateway issued, and never a raw cloud-provider credential. The add-in runs in a sandboxed iframe inside the Microsoft application, so it cannot use the operating system keychain the way Claude Code does. It keeps the credentials locally, in the browser's localStorage within that iframe, and does not sync them to Anthropic's servers.